Paste the correct tunnel's setup token at the prompt below when fixing a wrong domain or ID on a Helm-installed Claude Enterprise MCP tunnel whose certificate authority the setup component created. An install not named `mcp-tunnel` uses its own name.

```bash
kubectl -n mcp-tunnel delete secret tunnel-setup --ignore-not-found
(
  printf 'Setup token: '; read -rs TOKEN; echo
  [ -n "$TOKEN" ] && printf %s "$TOKEN" |
    kubectl -n mcp-tunnel create secret generic tunnel-setup \
      --from-file=setup-token=/dev/stdin
)
```

`kubectl` answers `secret/tunnel-setup created`, and the token now sits under `setup-token` in the `tunnel-setup` Secret. On a research preview tunnel, the steps apply only from release 3.0.0.